**"No operator human review" in EFS**

"No operator human review" is a guarantee of Anthropic's Enterprise Frontier Safeguards (EFS). Under it, neither Anthropic personnel nor cloud provider personnel access the customer's inputs and outputs. Only automated safety monitoring, the Anthropic system that looks for patterns of misuse across many requests, can access that data. The guarantee applies once EFS is live with the customer's own bucket.